The web adapter of Vercel's Chat SDK (web v1), used by the Chat SDK × Claude Managed Agents quickstart, can only write during a request it is answering. Proactive sends, such as scheduled briefs, therefore have no path on it. For anything the bot initiates, the quickstart's production notes point to a push-capable adapter: Slack, Telegram or WhatsApp.